**The evaluation pipeline: cost and benefit**

An evaluation pipeline scores a Claude prompt through automated testing, and the developer then iterates on the prompt using that objective data. The tradeoff has two sides. The pipeline requires more work and more cost upfront than trying the prompt by hand once or a few times. In return, it gives much more confidence in the prompt's reliability.